**Q: Oops, I deleted the Claude app from my phone before cancelling my subscription. Do I need to reinstall it just to unsubscribe?**

Reinstalling isn't necessary. A Pro, Max, or Ultra subscription bought in a Claude mobile app can still be cancelled after the app is removed from the device. If you subscribed through Claude for iOS, follow Apple's App Store resource titled "If you want to cancel a subscription from Apple." If you subscribed through Claude for Android, follow the Play Store resource titled "Cancel, pause, or change a subscription on Google Play." On either platform, cancel at least 24 hours before your next billing date to avoid being charged for the next billing period.